**`/usage` and `/usage-credits`**

`/usage` shows your plan limits in Claude Code and when they reset. `/usage-credits` obtains more usage after a limit is hit, and what it does depends on the plan: on Pro, Max, and Ultra it lets you buy additional usage, and on Team and Enterprise it requests that usage from your admin. For higher base limits, upgrade the plan; the options are listed at claude.com/pricing.